A vineyard's developer had planned to open an inbound firewall port so that staff could ask Claude about barrel inventory on an internal tool server. The network lead refuses and asks what would protect the traffic.

In Claude Enterprise, an MCP tunnel fits this case. It protects traffic between Anthropic and the tunnel stack deployed in the vineyard's network, with three layers:

1. **Outbound connection.** The tunnel client connects over TLS and authenticates with a connect token, so clients without a valid token don't receive the tunnel's requests.
2. **TLS session.** Traffic is encrypted from Anthropic through the tunnel to your proxy, so systems in between can't read or change MCP payloads.
3. **OAuth.** Sign-in on each MCP server prevents unauthorized tool use by traffic that has reached the server.

Some threats remain, including impersonation of the proxy with stolen credentials.